Tomasz, a contractor tidying a client's launch script, changed it to start each agent container in the background so the script would finish sooner. Now the agent's shell commands never run.

The cause is how the poller treats its script, as the README for the self-hosted sandbox of the MongoDB Atlas cookbook for Claude Managed Agents (anthropics/claude-cookbooks) explains. `ant beta:worker poll` posts a stop on the work item the moment its `--on-work` script returns, and the CLI offers no opt-out. A detached `docker run -d` returns right away, which lets the poller stop the work before the container can claim it. The `bash` tool call then never runs.

The fix is to make the script block until the container exits. The cookbook's `on-work.sh` does this by `exec`ing a `--rm` per-session container in the foreground.